Claude Security, which scans codebases with Claude Mythos 5, hands off to Claude Code on the web when users want to implement a suggested fix. Anthropic's August 21, 2026 description sets limits on that step. Interactive patching uses the models the organization has access to in Claude Code, and the Mythos scan itself does not extend Mythos access to other surfaces. Every patch must be reviewed and approved by a human before it can be implemented.